Every time a new data pipeline goes live, Kwame sets up an account for it in his company's Anthropic organization and notes it in a spreadsheet. The spreadsheet has drifted out of date, so he wants a Go command that creates the account and prints the real inventory.

The beta service `client.Beta.Organization.ServiceAccounts` in the Anthropic Go SDK does both jobs on one path. `New` creates a service account with POST /v1/organizations/service_accounts, and `List` calls GET /v1/organizations/service_accounts.

```go
var newParams anthropic.BetaOrganizationServiceAccountNewParams // fill in
account, err := client.Beta.Organization.ServiceAccounts.New(ctx, newParams)

var listParams anthropic.BetaOrganizationServiceAccountListParams
page, err := client.Beta.Organization.ServiceAccounts.List(ctx, listParams)
```

With `client` as the SDK client and `ctx` as a `context.Context`, `account` is a `*anthropic.BetaServiceAccount` and `page` is a `*pagination.PageCursor[anthropic.BetaServiceAccount]`. Kwame can build his inventory from that page.